# How to publish a first status page with project-artifact

project-artifact is a Claude Code plugin from Anthropic's claude-plugins-official repository that turns a project's sources into a published status page. These steps cover the first publication.

**1. Check how the session is signed in.** The plugin depends on `Artifact`, a tool built into Claude Code, and that tool requires a claude.ai login. A session running on an API key, Bedrock or Vertex does not have it. The plugin's README states that Claude Code Artifacts are available in beta on Team and Enterprise plans.

**2. Start the plugin.** Run the command below, or simply ask for a status page for the project.

```
/project-artifact
```

**3. Point it at the project's sources.** These can be the repo and its pull requests, a tracker or a design doc. From them the plugin builds the page, publishes it and reports the URL.

**4. Share the page.** The published page sits at a `claude.ai/code/artifact/...` address and starts out visible only to its creator. Open it in the claude.ai viewer and share it from there to give teammates access.

**5. Make the address easy to find.** Artifact URLs are minted by the server. After the first publish, the plugin records the URL so that later refreshes land on the same address. The README suggests bookmarking the link or adding it to the team's hub so that other people can locate the page.